**`session.status_terminated` and `session.thread_status_terminated`**

These are the terminated status events in Claude Managed Agents (beta). A loop over the session-level stream checks for `session.status_terminated`, and a loop over a single thread's stream checks for `session.thread_status_terminated`. Breaking on them, in addition to the idle events, lets an unrecoverable session error end the loop instead of leaving the stream open. In the Python SDK:

```python
# session-level stream
for ev in stream:
    if ev.type in ("session.status_idle", "session.status_terminated"):
        break

# thread stream
for ev in thread_stream:
    if ev.type in ("session.thread_status_idle", "session.thread_status_terminated"):
        break
```